Three keys, three failures. A developer at a dog-walking marketplace tries to remove a former teammate from the Claude Console organization with `DELETE /v1/organizations/users/{user_id}`. He uses a Console Admin API key, then his personal key, then a service account key, and each attempt returns a 403 with `api_key_sensitive_actions_disabled`.

Swapping keys won't help. Removing a member is a sensitive action in the Admin API, a request that can change access, weaken protections or move data, and by default no type of API key can perform one. He should send a short-lived access token with the `org:admin` scope and unset `ANTHROPIC_API_KEY`, because the SDK and the `ant` CLI send the key when both are set.

An admin could make an exception by turning on **Allow API keys to perform sensitive actions**. Doing so lets whoever finds a leaked key perform those actions as well.